The timeout in a Claude API bash tool implementation is the application's answer to a command that hangs. The bash tool has Claude request commands while the application runs them in a persistent shell session, so the deadline is enforced in application code. Once it passes, the application kills the shell, kills every process that shell started, and restarts the session. Anthropic's minimal example session leaves this piece out, although an implementation is not complete without it.